**A write-only key still adds plugins**

An admin might reason that a key unable to look up plugin IDs or view a Bundle's current list can't do much to a Claude Tag Bundle. That reasoning fails in the Claude Tag API (beta, Claude Enterprise organizations only). Without `read:plugins` or `read:claude_tag`, an Enterprise Admin API key remains able to add a plugin, and with it code that runs in Claude's Slack sessions. Who holds the key therefore still has to be restricted whenever it carries the one scope that is enough, `write:claude_tag`.